**AWS Signature Version 4 for Delete a Memory Store**

AWS Signature Version 4 (SigV4) is the authentication method in the example request for Delete a Memory Store, the Claude API's beta endpoint on Amazon Bedrock that irreversibly removes a store. Three curl options handle it:

```bash
--aws-sigv4 "aws:amz:$AWS_REGION:bedrock" \
--user "$AWS_ACCESS_KEY_ID:$AWS_SECRET_ACCESS_KEY" \
-H "x-amz-security-token: $AWS_SESSION_TOKEN"
```

The `--aws-sigv4` string names the region and ends in `bedrock`, `--user` passes the access key ID and secret access key joined by a colon, and the header carries the session token.